**`effort` and task-specific evaluation**

The effect of an `effort` level in the Claude API is not constant across task types, so its performance should be evaluated on the application's own use cases ahead of deployment. A Python loop can run a representative prompt at several levels, with `client` as an `anthropic.Anthropic()` instance and `test_messages` as one evaluation case:

```python
for level in ["low", "medium", "high"]:
    response = client.messages.create(
        model="claude-opus-5-6",
        max_tokens=4096,
        messages=test_messages,
        output_config={"effort": level},
    )
```

The responses are then compared before a level is chosen.